**Set-aside rules S1 and S2 in the daily Security posture check**

Rules S1 and S2 prepare stored attestation activities before the Compliance API's daily check compares them with current Security posture results. S1 covers an activity whose `action` is not `attested`, `changed`, `renewed`, `cleared`, or `lapsed`: leave it out of the whole check, and flag each new `action` value for review once. S2 covers an activity that names `mdm_cowork_required_organization`, which is counted as one for `mdm_chat_required_organization`.